A solo in-house attorney already set up one legal plugin from anthropics/claude-for-legal and doesn't want to describe her company again for `product-legal`. The plugins share a company profile at `~/.claude/plugins/config/claude-for-legal/company-profile.md`. When that file exists, the `product-legal` cold-start interview tells Claude to read it and show a one-line confirmation: "You're [name], [practice setting], at [company], [industry], operating in [jurisdictions]. Right?" She can say 'update' to change it. Once she confirms, the company questions are skipped. Had the file been missing, Claude would ask those questions, write the answers to the shared profile following `references/company-profile-template.md` in the plugin root, and tell her the other legal plugins will read it and skip them.